Consider a pipeline that expects Claude API output in the shape of a developer's schema and then runs tools based on it. If the output never came to match that schema, the pipeline should throw it away and skip tool execution altogether. The Messages response flags this situation in the field that explains why generation stopped: `stop_reason` is set to `"schema_enforcement_failed"`. That handling is the opposite of `tool_use`, the value that tells the application to go ahead and execute a tool.